A language-tutoring agent built on Claude was recently given a way to save notes about each learner. Its developer confirmed once, before tuning began, that saving works. Now he watches only the quality score and cannot tell whether the agent saves anything during eval runs.

The Claude API skill's hill-climbing workflow (`/claude-api hillclimb`), a loop of changing an app and rescoring it on a fixed eval, separates two questions: did the mechanism engage, and did it help? The first needs a leading indicator tracked as its own column, distinct from the score. Typical indicators are how often the agent wrote to memory, called the tool, or produced the artifact.

His early check was a wiring probe, which proves the mechanism can work. A memory-write column proves it did work in a given round.